**Which values a form element can be set to in the Claude browser toolset**

Strings, numbers and booleans are the three kinds of value that the Claude Messages API's `form_input` browser action can set on a form element. The type covering those three is `BrowserFormInputValue`, and it fills the `value` field. Beside it sit `target`, a `BrowserRefTarget` that identifies the element by reference, and `tab_id`, which is optional. The object holding all three fields is `BrowserFormInputInput`. A numeric example:

```json
{
  "target": { "type": "ref", "ref": "ref_7" },
  "value": 3
}
```